**Q: Our signing script leaves out key identifier extensions because I always treated them as optional decoration. Is that a problem for a server cert on an MCP tunnel in Claude Enterprise?**

Yes, both identifiers are required here. On a Claude Enterprise MCP tunnel, they tie the server certificate you issue to the certificate authority (CA) that signed it.

- The CA certificate must have a `SubjectKeyIdentifier`.
- The server certificate must have an `AuthorityKeyIdentifier`, and its value must match the CA's `SubjectKeyIdentifier`.

Having the extension on the server certificate isn't sufficient if the values differ, so compare them after issuing. Update the script for both certificates. The server certificate also has to be signed directly by a CA that is active on the tunnel.